The Blender MCP Server, offered through the Blender plugin in the Claude marketplace, has a prerequisite: an add-on is required in order to use it. Blender's listing on claude.com does not spell out the steps itself and instead asks users to follow the instructions at https://lab.blender.org/mcp-server/#addon.